**One of my Managed Agents sessions is running longer than expected. I was planning to put a $5 spending limit on it now. How do I do that?**

If that session was created without a budget, you can't add one. The optional `budget` parameter, a hard dollar cap on the session's spend, has to be set at creation. Once it exists it can be changed or removed, but it can never be added later.

For new sessions, pass `budget` in the create call (`client.beta.sessions.create()` in the TypeScript SDK) with the shape `{type: "limit", max_list_cost: {amount, currency}}`. The `amount` is in cents, so your $5 cap is `"500"`. A session that reaches its cap pauses in the `idle` status, and the attached `stop_reason` gives more information about why it stopped.